An account executive at a logistics company has a promising new prospect who wants a confidentiality agreement signed before talks continue. He forwards the document to legal and asks what happens next. The README of Anthropic's Legal Productivity Plugin walks through this case as its NDA triage example, where NDA means non-disclosure agreement. After the sales team sends the agreement over, counsel runs `/triage-nda` and pastes or uploads it. The command returns a GREEN, YELLOW or RED classification, and that result decides the path. Counsel approves a GREEN NDA directly. With YELLOW (specific issues to review) or RED (needs full counsel review), the flagged issues are addressed. The account executive can therefore expect either a direct approval or further work on particular points. The plugin's output is not legal advice, and its conclusions should be verified with qualified legal professionals.